**Q: My Claude Agent SDK agent only answers reporting questions through DBHub, so it can't change anything in Postgres, right?**

That assumption is unsafe. DBHub is an MCP (Model Context Protocol) server for databases, and its `execute_sql` tool runs whatever SQL the agent emits. That includes writes, unless you restrict the tool. The restriction is `readonly = true` in the DBHub configuration file:

```toml
[[tools]]
name = "execute_sql"
source = "production"
readonly = true
```

With that setting, DBHub rejects `INSERT`, `UPDATE`, `DELETE` and DDL statements, so your data can't be modified through the tool even if the agent emits a write. The `source` value refers to a `[[sources]]` block in the same file whose `id` is `"production"`.